Coaches who use a fitness booking app each connected their own Zoom account and approved the access. Some time later their actions start failing with a message that the credential has run out, and the app's mobile developer needs to decide how the code should react.

An app that performs per-user actions with user consent is a Zoom User OAuth app (authorization_code / PKCE). For this type, the Token + Scope Playbook in the partner-built Zoom plugin, part of Anthropic's knowledge-work-plugins repository, advises refreshing tokens and retrying on `code=201` "Access token is expired."

The developer's error handling watches for `code=201`, refreshes the token and then sends the request again. This advice is specific to User OAuth. For Server-to-Server OAuth, whose access tokens expire quickly, the playbook says to refresh on the server and cache with a buffer.